A release pipeline that ships its first build of a plugin to a Claude Enterprise organization needs no separate steps to register the plugin, add a version and select that version for members. All three outcomes follow from one Plugins API call, `POST /v1/organizations/plugins`. The resulting plugin belongs to the organization, and the build just uploaded is what members are served. Authenticate with an Enterprise Admin API key that carries `write:plugins`, and make sure the files satisfy the upload requirements. Organizations on Claude Platform (Claude Console), and those with HIPAA readiness enabled, have no access to this API.